"Can I build an editor for our access levels?" a developer at a freight-rail scheduling firm asks. Her mock-up has checkboxes for each permission and a save button, meant to update the company-defined roles in the firm's Claude Enterprise (claude.ai) organization.

A viewer is buildable, but the save button has nothing to call. The Admin API has exactly three custom-role endpoints, and each is a `GET`:

```
GET /v1/organizations/rbac_roles
GET /v1/organizations/rbac_roles/{rbac_role_id}
GET /v1/organizations/rbac_roles/{rbac_role_id}/permissions
```

They return the organization's custom roles, a single role, and the permissions that a role grants. They accept an Enterprise Admin API key with `read:members`, and the read-only `read:org_audit` scope works as well. Claude Console (Claude Platform) organizations cannot use them.

The roles themselves are managed in claude.ai organization settings (https://claude.ai/admin-settings), so her screen can display permissions and link there for edits.